Ten more cents per solved task lifted one model's solve rate from 87.4% to 92.8% on Anthropic's SWE-bench Pro subset. The cost went from $0.12 USD to $0.22 USD, calculated as a customer is billed, and the scores are not comparable to the public leaderboard. The model stayed the same in both runs. What changed was the effort level of Claude Opus 5.5, from `low` up to `medium`, its default.